Amara builds mobile apps and keeps a scratch note listing the files she is editing. Whenever a long Claude Code session gets condensed, she pastes the note in so Claude knows where they were. She would like to stop doing that by hand.

Claude Code can automate it with a hook, a piece of code that runs at a fixed moment in the session. Compaction drops a lot of detail from a long conversation, and a SessionStart hook with the `compact` matcher runs right after it. Amara has the hook's command print a short summary of the files being worked on; `git status --short`, which lists uncommitted changes, is one such command. That printed summary goes back into context, so Claude picks up where it left off instead of starting cold. She registers it in a settings file and uses SessionStart rather than PostCompact, which is not the hook for re-injecting context.